Worried about paying for the same summary fifty times, the developer of a beekeeping logbook plans to condense a season-long chat only at the very end, so the summary travels with as few requests as possible.

That delay saves no compaction cost. With on-demand compaction, a Messages API beta on select models, the app sends one request with `"compaction": {"type": "summarize"}` and receives a signed `compaction` block holding the summary. That summarization call is billed like any other request. Returning the block in `messages` on later requests adds no compaction cost.

The logbook can therefore compact after any completed turn. On each later request, the block goes first in `messages`, exactly as returned and with its signature, and the messages it summarizes are removed. Each of those requests still needs the `compact-2026-09-04` beta header.